Adaeze co-authored a change to the Model Context Protocol (MCP) but has a flight on the day of the review meeting. She worries that her absence sinks the proposal, and she assumes a show of hands will settle it on the spot.

Neither worry matches how MCP's formal review of a SEP, a proposal put before the Core Maintainers, works. The presenter can be the author, the working group lead, or the sponsoring Core Maintainer, so her working group lead can take the slot. Whoever presents covers three things: the proposal itself, the questions that remain open, and any feedback from implementation.

The decision comes through a vote that runs on after the meeting. Once the presentation is over, the SEP's sponsor opens the acceptance vote, and it remains open for 7 calendar days.